**Adding a setting before every device is upgraded**

An admin who wants a new setting ready on the server while some devices still run older Claude Desktop releases doesn't need to wait for the rollout to finish. A release that came out before the key became available ignores it, so the setting has no effect on that device until the app is upgraded. This is how Claude Desktop treats not-yet-available keys in a bootstrap response, the configuration document sent by the organization's bootstrap server.